Phase 4 of the deck-refresh skill, found in Anthropic's anthropics/financial-services repository, tells Claude to make the smallest edit that accomplishes each change. For text in a shape, the value changes while font, size, color and bold state stay exactly as they were. For a table, only the cell changes and the rest of the table is left alone. Claude is not to reformat anything it didn't need to touch, because the skill treats the deck as the source of truth for formatting.